# Decision guide: how much work is an Anthropic Go SDK upgrade?

For a Go project that is catching up to version 1.20.0 of anthropic-sdk-go, the effort depends on where it starts and what it uses.

**Starting before 0.2.0-beta.1.** Plan a full migration. That release, dated 2025-03-25, was the breaking migration to v2.

**Starting on a 0.2.0 beta.** Expect to cross 1.0.0 (2025-05-21), whose breaking changes renamed the variant constructors and removed "is present". Both affect existing code.

**Starting on 1.0.0 through 1.12.0 and wanting context management or skills.** These were feature additions from autumn 2025. Context management features came in 1.13.0 (2025-09-29), agent skills in 1.15.0 (2025-10-28), and the ability to clear thinking in context management in 1.16.0 (2025-10-29). A project on 1.13.0 has context management but must still upgrade to clear thinking.

**Starting on 1.18.0 or 1.19.0 and using structured outputs.** The structured outputs beta was added in 1.18.0 (2025-11-14). Version 1.20.0 (2026-01-29) then added Structured Outputs in the Messages API and migrated the message format so that it is sent in `output_config` instead of `output_format`. Review every place that sets the format.

**Starting before 1.18.0 and adopting structured outputs for the first time.** Going directly to 1.20.0 or later lets the new code use `output_config` from the start, with no `output_format` code to migrate afterward.